Priya administers Claude for a hospital supply company and believes early-stage features only matter to programmers, so she has never checked whether any affect her own admin work or her teams' projects.

The Claude Help Center article "Available beta and research preview features" shows otherwise. Its table of current pre-release features spans seven categories: API and developer, Claude Code, Artifacts, Enterprise admin, Connectors, Projects, and Meetings. Every entry in that table has the status Beta, the label for features that are stable enough for regular use but still being refined. Enterprise admin and Artifacts each have several entries. Priya should look through the Enterprise admin, Projects and Connectors rows, then open each linked article, since availability varies by plan.